An internal auditor asked for February's skill activity, set the end of the range to 28 February, and found the last day of the month missing from the totals.

On the Claude API's Get Skill Usage endpoint (Claude Enterprise plan, `read:analytics` API key), `ending_date` is exclusive, so February 2026 ends at 1 March:

```
GET /v1/organizations/analytics/skills?starting_date=2026-02-01&ending_date=2026-03-01
```

The value is a UTC date in YYYY-MM-DD format and is valid only alongside `starting_date`. It can be no later than today and no more than 366 days after `starting_date`. Leaving it out defaults it to today. That default is resolved once, when the first page is served, and reused for the remaining pages, so a long paging run that crosses midnight UTC keeps the same end date throughout.